Three things decide whether an investigation document is actually privileged: whether an attorney directs the investigation, why the document was created, and how it is later used or disclosed. A work-product header on the page signals the intended protection and should be included, yet the label alone confers nothing. This is the position taken in the privilege notice of the internal-investigation skill, from the employment-legal plugin in Anthropic's claude-for-legal GitHub repository.